A finance analyst named Tomás is preparing a slide on how Claude spread through his company, and he wants a timeline of which organization was set up first, second and third. His colleague in engineering offers to pull the list and write a small routine to put it in chronological order.

That routine is unnecessary. The Compliance API's List organizations endpoint, `GET /v1/compliance/organizations`, already returns the organizations under the parent organization sorted by creation date in ascending order. The oldest organization is the first item in the `data` array and newer ones follow. Each item has a `created_at` timestamp in RFC 3339 format, such as `2025-03-12T18:22:41.123456+00:00`, which Tomás can use as the date on his timeline. If he wanted the most recently created organization instead, he would look at the final item of the last page.